`claude -w feature-auth` starts a Claude Code session in a new worktree, which is a fresh checkout of the repository. It is meant for running separate pieces of work at the same time: each session gets a checkout of its own, so one session's edits can't collide with another's.

```bash
claude -w feature-auth
```

In the desktop app, turning on the **Worktree** option has the same effect. Every Anthropic-hosted cloud session is given its own checkout as well.